Adding up percentages on a napkin, the developer of a ferry-timetable assistant on the Claude API concludes that five speed ideas should halve the wait, and plans to ship all five at once.

That sum is unreliable, because latency effects don't simply add. Testing goes in two stages. First, each of the five changes runs by itself against the current setup, timed in the same run on the same tasks. Second, only the changes that helped are combined and measured together.

Suppose prompt caching, prefetching the day's sailings and dropping commentary between tool calls each help alone, while the other two show nothing. Those three go into the combined run, and that run's figure is the one that describes the bundle. Nothing counts as a win until the eval, the project's quality test, also shows that answers held.